**A one-page view of how a business is growing**

Three actions for this week, alongside channel-by-channel sales, marketing results and customer reviews, fit on a single page that Claude can assemble for a business owner. The default inputs are Shopify, Square, Stripe, PayPal, Intuit QuickBooks, Intuit Mailchimp, TikTok Ads, HubSpot, Gmail and Slack. That page comes from `growth-pulse`, a skill in Claude's Small Business plugin (Pro, Max, Ultra, Team or Enterprise plan).